# Per-project analytics in the Claude API: the Get Project Usage endpoint

Organizations on a Claude Enterprise plan can read how much each project is used through Get Project Usage, an analytics endpoint of the Claude API reached at `GET /v1/organizations/analytics/projects`. The calling API key must carry the `read:analytics` scope. A response lists activity metrics for each project, ordered by project ID unless another sort is requested, and long result sets are split into pages linked by a cursor.

Coverage is limited to projects in the new projects experience. Classic projects are absent from this endpoint and are reported by `/apps/chat/projects`.

## Choosing the day

The optional `date` query parameter selects one UTC day, written as YYYY-MM-DD. The earliest accepted value is 2026-01-01. A request for a range of days uses `starting_date` instead, and the two parameters should not appear in the same request.

```bash
curl -G https://api.anthropic.com/v1/organizations/analytics/projects \
    -d date=2026-03-10 \
    -H 'anthropic-version: 2026-10-21' \
    -H "Authorization: Bearer $ANTHROPIC_API_KEY"
```

Recent days take time to appear. The typical lag is one day, although it varies by query, and asking for a day that is too recent produces an error naming the latest day available. Numbers can also be revised by a few percent during the days that follow.

## Reading a row

Every row carries a `project_id`, a tagged identifier of the form `chan_...`. The `project_name` field holds the name a member gave the project. It is null in four cases: the project has no name, is private, is deleted, or cannot be resolved.

The `project_status` field describes the present. A project that was busy on March 10 and archived later shows `archived` in the March 10 report. The values are `active` and `archived`, with null for deleted or unresolvable projects, and more values may be added.